**Q: Porting from TypeScript to Python on the Claude Agent SDK. How do I get at the cache token counts now?**

Use dictionary access. In the TypeScript SDK, `cache_creation_input_tokens` and `cache_read_input_tokens` are typed fields on the `Usage` object. In the Python SDK, they are keys in the `ResultMessage.usage` dict, and `usage` is typed as optional, so check that it isn't `None` before reading:

```python
import asyncio
from claude_agent_sdk import query, ResultMessage

async def main():
    async for message in query(prompt="Summarize this project"):
        if isinstance(message, ResultMessage) and message.usage is not None:
            print(message.usage.get("cache_read_input_tokens", 0))
            print(message.usage.get("cache_creation_input_tokens", 0))

asyncio.run(main())
```

The first key counts tokens read from existing cache entries at a reduced rate, and the second counts tokens that created new entries at a higher rate than standard input.